**Q: Update Agent URL on Claude Platform on AWS? And where does the region go?**

The region goes in the host name. For the Claude Managed Agents Update Agent call (beta, header `anthropic-beta: managed-agents-2026-04-01`), Claude Platform on AWS uses this address:

```
https://aws-external-anthropic.$AWS_REGION.api.aws/v1/agents/$AGENT_ID
```

`$AWS_REGION` sits between `aws-external-anthropic.` and `.api.aws`, so a different region means a different host. The path after the host, `/v1/agents/$AGENT_ID`, matches the path on the direct Claude API, and `$AGENT_ID` is the unique identifier of the agent being updated. The method is `POST`. The same region value appears a second time in the curl signing option, `--aws-sigv4 "aws:amz:$AWS_REGION:aws-external-anthropic"`, so using one variable for both keeps them in step.